**Q: Am I right that Enterprise Search is supposed to tell me which tools it actually searched? I want to know how complete an answer is.**

You are right. The source-management skill in Anthropic's Enterprise Search plugin tells Claude to include which sources were searched when reporting results, so the user knows the scope of the answer. It also has Claude track each source's availability during a session as available, not connected or rate limited. These lines from the skill's example show all three states, with `~~` marking a placeholder for a source category:

```
Source Status:
  ~~chat:        ✓ Available
  ~~CRM:   ✗ Not connected
  ~~knowledge base:      ⚠ Rate limited (retry in 2 min)
```